A partner at a small branding agency has just signed a new client and needs a shared space for the account, with somewhere to track tasks and somewhere to show progress. Her earlier attempts grew messy, and she wants to see a plan for the layout.

The `actvox-team-setup` skill in the ActVox plugin for Claude covers this. It is for when a user wants to set up or reorganize an ActVox workspace for a team, a project or a client. The pieces it deals with are sections, a task board, a status page and a file named `ACTVOX.md`. The skill interviews the user first and then proposes an exact structure, so the partner answers questions before any layout is suggested. Because reorganizing is in scope too, she could use the same skill on the agency's older, cluttered workspaces.